Lena is testing a `create_invoice` tool on an OAuth-protected MCP server. She fires repeated calls at it, every one fails, and no authorization prompt ever appears.

An MCP Inspector load run does not prompt for OAuth step-up, which is how a session gains scopes it lacks. A tool that needs such scopes fails every call, and the challenge shows in the summary's `errorMessages`, which is where Lena can confirm the cause. The fix is to run one plain `tools/call` of the tool first, without `--load`, to grant the scopes, and load the tool afterwards:

```bash
# once, to grant the scopes
mcp-inspector --cli <server> --method tools/call --tool-name create_invoice \
  --tool-arg customer=demo

# then the load run
mcp-inspector --cli <server> --method tools/call --tool-name create_invoice \
  --tool-arg customer=demo --load --load-requests 1000
```